# Skills versus plugins in Claude's directory: installing and turning off

Claude's unified directory offers both skills and plugins, and the two are handled in slightly different ways. A skill is something Claude can use automatically when relevant. A plugin comes with its own skills and commands.

| | Skill | Plugin |
|---|---|---|
| How to install | Customize > Skills, "+" button, "Browse skills," then "Add" | Select the plugin, then click "Add" |
| Result | Added to your skills list | Saved to your account |
| How to stop using it | Toggle it off | Open it and select "Remove" |

**Does a new skill need to be switched on?** No. Once added, it appears in Customize > Skills and is enabled by default, ready for Claude to use when it fits the task.

**Is toggling a skill off permanent?** It isn't. You can switch a skill off at any time, and because it stays in the directory, you can re-enable it later.

**What does "Remove" do for a plugin?** Opening the plugin and selecting "Remove" takes it off your account.

**Where can an added plugin be used?** Its skills and commands are available in chat, meaning Claude on the web and the Chat tab in Claude Desktop. They are also available in Cowork and in Claude Code sessions, provided those sessions are signed in with the same Claude account.